**Q: Only want one category of Claude rate limit back, not the whole list. Is there a filter?**

Yes. The Rate Limits API, part of Claude Platform's Admin API, accepts a `group_type` query parameter that restricts the list to a single group type.

The values it takes line up with what you see in responses. Every entry includes a `group` object identifying the rate limit group it applies to, and that object always has two fields: `id` and `type`. The `type` field holds one of the `group_type` values, for example `model_group` or `batch`:

```json
{ "type": "batch", "id": "rlg_01Wn3pBz6kCg9vHtQ7mLxD5a" }
```

A `type` read from an unfiltered response can therefore be passed back as `group_type` to narrow the next request. Because `id` and `type` are always present, code can read both on any entry.